**Timeline: How Athena Intelligence Changed with Each Claude Generation**

Claude is the core intelligence layer across every major workflow at Athena Intelligence, a startup that pairs an AI-native workspace with an autonomous agent, and it powers the vast majority of the platform's autonomous work. Anthropic's case study on Athena says the platform's evolution maps directly to Claude's generational improvements.

**Claude 3 era.** Athena worked mainly as a copilot, meaning an assistant for individual tasks such as querying data and drafting summaries. Multi-step workflows still broke down.

**Claude Sonnet 3.5.** Instruction-following improved enough that Athena could reliably execute multi-step workflows described in plain English. Custom model training was no longer needed.

**Claude Sonnet 4.5 and Claude Opus 4.5.** The platform began planning, executing, adapting and delivering end-to-end professional workflows.

**At the time of the case study.** Two models divided the load. Claude Sonnet 4.5 handled the bulk of the autonomous workflows. Claude Opus 4.6 took the harder problems, including multi-entity financial modeling, deep legal research across large document sets, and compliance workflows that require high precision.

**Launch of Claude Sonnet 4.6.** The new model was live on Athena within 30 minutes, with no retraining, re-prompting or downtime. Athena had built on Claude's API without model-specific integration code, so a new version is a config update in three steps: validate against the test suite, update the model pointer, deploy. Founder and CEO Brendon Geils said of the quick switch: "That's only possible because Claude's out-of-the-box instruction-following is strong enough that we've never needed brittle fine-tuned layers on top of it."